Discernment-nudge, a skill in Anthropic's anthropics/skills repository, has Claude close certain substantive answers with a nudge, a short set of follow-up questions for the user. The skill warns against writing these questions generically. It gives "Can you verify those facts?" as an example of a generic prompt and says that prompts of this kind defeat the purpose, because "the value is in the specificity."